An internal dashboard might need to display the Claude Platform rate limits that apply right now to an organization and to its workspaces. A separate automation job might need to set a rate limit on one of those workspaces. Both tasks can be done programmatically through the same interface, the Rate Limits API, which reads current limits at the organization and workspace levels and sets them at the workspace level.